An e-sports tournament site generates match recaps from workers that live in a VPC, an isolated virtual network in AWS. The network engineer's standard for the site is that workers reach outside services over private AWS connections, and the developer's stopgap is one relay machine that forwards calls to Claude.

If the recaps use Claude Platform on AWS, the Anthropic-operated offering accessed through an AWS account, there is a supported alternative to the relay. AWS PrivateLink is supported for connecting a VPC to the Claude Platform on AWS endpoint, whose base URL has this form:

```text
aws-external-anthropic.{region}.api.aws
```

The developer and the network engineer can set up PrivateLink between the workers' VPC and that endpoint. Requests still authenticate with AWS IAM (SigV4) or a Claude Platform on AWS API key.